**What arrives when an agent's access token nears expiry**

As an agent's access token for your MCP server approaches expiry, Anthropic obtains a replacement by signing another JWT for your token endpoint. That JWT is a fresh workload authorization grant, the beta mechanism that lets agents in Claude Managed Agents get access with their own identity. Your authorization server verifies it like any grant and returns a new access token if all checks pass. Signing a new grant is the renewal path, so don't issue a refresh token.